The operations director of a regional publisher reads that one admin screen can now cover the coding assistant and the Office add-ins. She asks whether her company qualifies and how settled the feature is before she plans a rollout.

Two conditions apply, according to Anthropic's changelog of November 20, 2026. First, console setup for Claude Code and for the Claude for Microsoft 365 add-ins (Excel, PowerPoint, Word and Outlook) is in beta. Second, it is for organizations that Anthropic has set up on the Enterprise Admin Console. The entry lists its department as IT and admins and its account type as API. The director's first step is therefore to check with her IT team whether Anthropic has set the company up on the Enterprise Admin Console, and to treat the feature as a beta in her plan.